**Reporting a worktree's location from an HTTP endpoint**

An HTTP endpoint that handles worktree creation for Claude Code can't print to stdout the way a command hook does, so it reports the directory in JSON. The response body must look like `{ "hookSpecificOutput": { "hookEventName": "WorktreeCreate", "worktreePath": "/absolute/path" } }`, with the created directory's path as the value of `worktreePath`. If no path comes back, worktree creation fails with an error. That is the output format for a WorktreeCreate HTTP hook, configured with `type: "http"`.